Web fetch has stable status on four platforms: the Claude API, Claude Platform on AWS, Claude Models on Google Cloud (Anthropic managed) and Microsoft Foundry. The tool retrieves webpages and PDFs for Claude. On Microsoft Foundry, a deployment hosted on Azure gets only the basic version, `web_fetch_20250910`. For Claude Mythos Preview, the platforms where web fetch is available are the Claude API and Microsoft Foundry.